`CLAUDE_CODE_DISABLE_ALTERNATE_SCREEN` is an environment variable that Claude Code added in version 2.1.132. Set to `1`, it opts out of the fullscreen alternate-screen renderer. The conversation then stays in the terminal's native scrollback instead of being drawn by that fullscreen renderer.

```
CLAUDE_CODE_DISABLE_ALTERNATE_SCREEN=1
```